A command-line tool that should display Claude's words as they arrive has to pick the text-bearing events out of the stream and pass over the rest. With the Claude API TypeScript SDK, the loop over `client.messages.stream(...)` skips any event that is not a `content_block_delta`, then skips any delta whose type is not `text_delta`. Each remaining event carries a fragment in `event.delta.text`, ready to be written out.

```typescript
import Anthropic from "@anthropic-ai/sdk";

const client = new Anthropic();
const stream = client.messages.stream({
  model: "claude-opus-5-6",
  max_tokens: 64000,
  messages: [{ role: "user", content: "Tell a bedtime story" }],
});

for await (const event of stream) {
  if (event.type !== "content_block_delta") continue;
  if (event.delta.type !== "text_delta") continue;
  process.stdout.write(event.delta.text);
}
```